So that a user can follow regulatory research as it happens, Claude is told to announce every action with a set status line. A database query appears as `🔍 Searching [DATABASE] for [terms]...`, a document review as `📄 Reviewing [TYPE]: [name/number]...`, and a regulation lookup as `📋 Checking [CFR REF] for [purpose]...`. Results are reported with `✓ Found [N] results: [summary]`, and an empty search with `⚠️ No direct matches. Expanding search to [alternative]...`. This always-on reporting is the Status Reporting Protocol in Step 1 of the Clinical Trial Protocol skill in Anthropic's anthropics/healthcare repository.